**Q: My plan is to upgrade our Kubernetes install of self-hosted Claude Managed Agents from 0.16.0 first and tidy up file settings afterward. Safe?**

No. Two steps have to happen while the old release is still in place.

First, 0.17.0 and earlier can delete files that a session still needs when `dispatcher.retentionDays` is more than `0`. Set it to `0` and apply that change to the old release before upgrading. If Argo CD or a similar tool manages the deployment, apply it through that tool.

Second, an upgrade from 0.16.0 or earlier can permanently delete the `/workspace` volumes of sessions that were deleted or lost in a restore. Copy out any files you need from those volumes while the old release still runs.